`dispatcher.retentionDays`, the retention setting in Kubernetes deployments of self-hosted Claude Managed Agents, needs an extra check on servers that don't run the latest release. On such a server, find out whether this setting can delete files during an agent's pause. The files at stake are those in sessions' `/workspace` volumes, which on Kubernetes are named `workspace-<sandbox-name>`.